**Q: New to Claude Code here! I cloned my team's repo, and its `.claude/settings.json` turns a plugin on. I figured cloning was all I had to do, but the plugin never shows up. Is something broken?**

Probably not. By default, a plugin enabled only in the project's `.claude/settings.json` doesn't load at session start until you install it on your own machine.

To confirm, open `/plugin` and look at the **Errors** tab. If the plugin's marketplace (the catalog it comes from) was on your machine when the session started, you'll see a line ending in `isn't installed here`.

Some plugins load without an install, such as one in a seed directory or one listed by a relative path in a marketplace you added from a local path.